**What summaries looked like without `summary_prompt`**

`summary_prompt` is an optional field of `compaction_control` that supplies a custom prompt for the summary written during SDK-based compaction on `client.beta.messages.tool_runner` (Anthropic Python SDK 0.74.1 or later). The support-ticket run in the Claude Cookbook tutorial of November 24, 2025 left it out. The summaries Claude produced in that run were organized into a task overview, completed items, the current in-progress item, next steps, key knowledge learned and remaining work. Server-side compaction is recommended for Opus 4.6. The run used only two fields:

```python
compaction_control={
    "enabled": True,
    "context_token_threshold": 5000,
}
```